# How to write a useful debug record for a Claude ID token

A short record of each ID token makes problems with signing in with Claude (a Beta Service) easier to trace. The ID token is a signed JWT with a header and claims. Validate it before using any claim, and then collect these values. The sample is the app's own format, with made-up values.

```json
{
  "alg": "ES256",
  "kid": "example-key-id",
  "jti": "example-token-id",
  "iat": 1767261600,
  "exp": 1767262200,
  "sub": "Example-Subject-Value"
}
```

1. **Copy `kid` and `alg` from the header.** They name the key that signed the token. The same pair labels a key in the set at `jwks_uri`, and matching the pair is how the verifier selects the key. An ES256 token leads to a P-256 elliptic curve key, and an RS256 token leads to an RSA key.
2. **Compare `alg` with the app's setting.** ES256 is the default, and RS256 applies after a switch in the Claude Console. Outside a switch, the app accepts only its configured algorithm, although the discovery document lists both.
3. **Record `jti`.** It is the token's unique ID, so it tells two tokens for the same person apart.
4. **Record the times.** `iat` and `exp` give issue and expiry, 600 seconds apart in the sample because the token lasts 10 minutes. Add `nbf`, the time before which the token isn't valid, when investigating early rejections.
5. **Keep `sub` exactly as received.** It is opaque, so nothing should be parsed out of it. Allow for 255 ASCII characters, and search with case-sensitive matching, because values that differ only in case aren't the same identifier.